**`workers_polling`**

`workers_polling` is the queue stats field that shows whether a worker is connected to a Claude Managed Agents self-hosted environment (beta). A value of at least 1 confirms the connection. On the Claude API, fetch it from your own machine with `ANTHROPIC_API_KEY` set to your Claude API key, not to the environment key that the worker uses. In Python, with `environment_id` holding the environment's ID:

```python
client = anthropic.Anthropic()

stats = client.beta.environments.work.stats(environment_id)
print(f"workers_polling={stats.workers_polling}")
```